**`created_at`, `updated_at` and `badge_issued_at`**

These top-level fields are the UTC timestamps of a Claude Academy enrollment in the Admin API. `created_at` is the member's first enrollment; for one that came from Skilljar, the former course site, it has the date from there. `updated_at` is the latest of Claude Academy recording the enrollment, its last status or badge change, and the member moving it to your organization. `badge_issued_at` is when the member got the course's badge, or `null` without one.

```json
"created_at": "2026-10-03T16:20:00Z",
"updated_at": "2026-10-04T09:12:30.500000Z",
"badge_issued_at": null
```